The `cold-start-interview` skill in the litigation-legal plugin, from Anthropic's anthropics/claude-for-legal repository, carries forward practice profiles left in an old location. It looks for a populated CLAUDE.md, meaning one with no `[PLACEHOLDER]` markers, at the old cache path:

```
~/.claude/plugins/cache/claude-for-legal/litigation-legal/*/CLAUDE.md
```

If such a file exists there and none exists at the config path `~/.claude/plugins/config/claude-for-legal/litigation-legal/CLAUDE.md`, the skill tells Claude to copy it over and to show the user what was migrated.